**Two views of the Chief of Staff Agent compared**

The file `flow_diagram.md` in `claude_agent_sdk/chief_of_staff_agent`, part of Anthropic's claude-cookbooks GitHub repository, describes the Chief of Staff Agent example twice. Both descriptions are diagrams in Mermaid, a text notation for diagrams, and they answer different questions.

| | Component graph | Sequence diagram |
|---|---|---|
| Mermaid declaration | `graph TD` | `sequenceDiagram` |
| Heading | Chief of Staff Agent Architecture | Expected Agent Communication Flow |
| Subject | What connects to what | The expected order of messages |
| Role of the user | Talks to the Chief of Staff Agent | Sends a command and receives an executive summary |
| Hooks | One component of the main agent | A post-write hook that logs to an audit trail |

In the component graph, hooks are one of six things attached to the Chief of Staff Agent. The other five are output styles, slash commands, tools, a `financial_data/` directory and a `CLAUDE.md` file acting as memory. That view gives no order of events.

Timing comes from the sequence diagram, which places the hook near the end of a request. Once results have arrived from the subagent, the secondary agent that did the delegated work, the Chief of Staff writes the report to disk. It next triggers the post-write hook, and the hook makes an entry in the audit trail. The executive summary to the user is the final message.

Some components appear in one view only. `CLAUDE.md`, `financial_data/` and output styles are in the component graph but are not participants in the sequence diagram.